Of the two key types used with the Claude Compliance API, the Console Admin API key is the one that can have an expiration date; Compliance Access Keys are created without one. Once an Admin key's date has gone by, requests that carry it stop authenticating, and the remedy is a newly created key. The failure appears as status 401 with `error.type` set to `authentication_error` and the message `API key has expired.`